**`Resource: "*"` for telemetry destination statements**

`Resource: "*"` is the value to use when an AWS IAM statement covers the account-scoped telemetry destination actions of Claude Platform on AWS. Seven of the nine telemetry destination actions fall in that group, including `GetAccountTelemetryDestination`, `TestAccountTelemetryDestination` and `ListAccountTelemetryDestinationWorkspaces`. Naming a workspace ARN on any of the seven has no effect. The two that fall outside the group are `AddTelemetryDestinationWorkspace` and `RemoveTelemetryDestinationWorkspace`, which apply to the workspace given in the route.